**My app needs Claude Fable 5.2 to call one particular tool on this turn. Forcing it is rejected. Should I rewrite the system prompt for that request?**

Leave the `system` prompt alone: changing it mid-conversation and sending thinking blocks back returns a 400 error on Claude Fable 5.2. Append a mid-conversation system message, a message with `role: "system"`, after the latest `user` turn. It should do three things: name the tool, say the call is required for this turn, and tell Claude to open its response with that call.

Because you only append, earlier turns are unchanged, and their prompt cache hits and thinking blocks stay valid. Confirm that mid-conversation system messages are available on your platform first.